The Seismic MCP Connector for Claude offers three tools, which its Claude marketplace listing names as follows:

- `generative_search_for_retrieving_contents`
- `generative_search_for_answer_or_summary`
- `generate_livesend_link`

The first two share the prefix `generative_search_for_`, which matches the listing's summary of the Seismic plugin as connecting Claude to Seismic MCP for generative search. The third, `generate_livesend_link`, is the only tool name without that prefix.